If a self-hosted Claude Managed Agents server on the `anthropic` inference provider rejects an agent with `model is not supported` when you save it, the server may have had no model list in which to find a model newer than its release. A gateway in the request path is a possible reason, since it might not serve that list. Check whether one is named in `ANTHROPIC_BASE_URL`.